**List Invites and Get Invite (Claude API)**

List Invites and Get Invite are the two GET operations in the Claude API's organization Invites resource. List Invites lists the organization's invites. Get Invite retrieves a single invite, chosen by the ID placed in the `{invite_id}` segment of the path. Both use the same HTTP method and differ in their paths.

```
GET /v1/organizations/invites               List Invites
GET /v1/organizations/invites/{invite_id}   Get Invite
```